**Can downloads go in a subfolder of my uploads directory?**

*One tidy tree would be nice: `/task/uploads` and `/task/uploads/downloads`. This is for Claude's browser toolset.*

No, that layout produces a configuration error. The file policy in the beta browser toolset (`BetaLocalFilePolicy` in the Anthropic Python SDK, `BetaNodeFilePolicy` in TypeScript) rejects a download directory in three cases: it is itself an upload root (a directory uploads are allowed from), it sits inside an upload root, or it contains one. Separate directories such as `/task/uploads` and `/task/downloads` avoid all three.

The overlap check isn't guaranteed to notice symlinks. Verify yourself that no symlink makes the download directory and an upload root the same place, or nests either one in the other.